A team lead at a game studio has two pull requests with no feedback from Claude. His habit is to treat every missing review the same way, yet the two cases have different causes.

With Code Review in Claude Code, the title of the **Claude Code Review** check run separates them. **Code review failed** or **Code review timed out** means the review didn't finish. Unless the summary says a new review was queued automatically, he runs it again with a top-level `@claude review` comment, or with **Re-run** in GitHub's **Checks** tab if the pull request isn't from a fork. **Code review declined** means the review didn't run. For that one he reads the check run's summary to see whether it names a budget or a spend limit, which points to a budget problem.